CLAUDE.md, the contributor guide in the anthropics/anthropic-sdk-csharp repository, lists "Rewriting the request to make it 'work'" among its common mistakes. Contributors are told not to hoist, merge, reorder or drop parts of a request that the caller built. The SDK should map inputs as-is and leave rejection to the Claude API, so unsupported input produces an actionable 400 instead of silently different semantics. One kind of change is allowed: when the platform adaptation handlers move `model` into the URL or put `anthropic_version` and `anthropic_beta` into the body, the guide counts that protocol translation as mapping.